Kwame runs a workshop for a university software club and has an hour to teach students how to build their own Claude Code shortcuts. He would rather hand out a short catalogue of reusable shapes than a pile of finished files.

The simple examples in the command-development skill of Anthropic's plugin-dev plugin list seven key patterns for slash commands, each with a suggested use:

1. Read-only analysis, for code review, documentation and analysis.
2. Git operations, for repository status and commit analysis.
3. Single argument, for file operations and targeted actions.
4. Multiple arguments, for workflows, deployments and comparisons.
5. Fast execution, for simple, repetitive commands.
6. File comparison, for diff analysis and migration planning.
7. Context gathering, for informed decision making.

Kwame prints the list and asks each student to pick the pattern whose suggested use matches a task they repeat.